Some Claude API keys are scoped to a whole organization: personal keys and service account keys can have this scope. A request made with such a key has to state which workspace it is for. In the Anthropic Go SDK, that choice can be made call by call with a per-request option, and the workspace ID belongs in the request header named `anthropic-workspace-id`.